Two million input tokens plus one million output tokens come to $7 at base rates of $1 / MTok in and $5 / MTok out (MTok is a million tokens). Those rates belong to Claude Haiku 4.5, now a legacy model. A developer comparing costs within the Haiku line will find a lower entry point on the newer generation: pricing from $0.10 for input and $0.50 for output per million tokens, which applies to Claude Haiku 5.5.